**Controlling the picture in the Zoom Video SDK for Web**

The Zoom Video SDK for Web is a JavaScript library for custom video sessions in the browser. The video-sdk/web skill of the Zoom plugin, a partner-built plugin in Anthropic's knowledge-work-plugins repository, covers four features that affect how video looks and how it is delivered.

Resolution is expressed with the `VideoQuality` enum, imported from `@zoom/videosdk`. It has five members: `Video_90P` (0), `Video_180P` (1), `Video_360P` (2), `Video_720P` (3) and `Video_1080P` (4). The skill marks `Video_360P` as recommended for most cases.

WebRTC mode is chosen when the client is initialized. The skill describes it as direct peer-to-peer streaming with HD video support:

```javascript
await client.init('en-US', 'Global', {
  patchJsMedia: true,
  webrtc: true
});
```

Backgrounds are handled by one method on the media stream, the object returned by `client.getMediaStream()`. Calling `stream.updateVirtualBackgroundImage()` with `'blur'` blurs the background, an image URL replaces it, and `undefined` removes the virtual background. The skill says always to check `stream.isSupportVirtualBackground()` first.

Custom effects use the `VideoProcessor` class, which lets an app intercept and modify video frames. The skill's example subclass, in a file named `video-processor-worker.js`, copies each input frame to the output, writes text over it and returns `true`:

```javascript
// video-processor-worker.js
class MyVideoProcessor extends VideoProcessor {
  processFrame(input, output) {
    const ctx = output.getContext('2d');
    ctx.drawImage(input, 0, 0);

    // Add overlay
    ctx.fillStyle = 'white';
    ctx.font = '24px Arial';
    ctx.fillText('Live', 20, 40);

    return true;
  }
}
```